`enabled` and `defer_loading` are the two boolean options for tools in an `mcp_toolset`, the object that configures a remote Model Context Protocol server's tools in the Claude Messages API's MCP connector (beta). Both work in the set-wide `default_config` and in per-tool `configs` entries. `enabled` says whether the tool is enabled and defaults to `true`. `defer_loading` defaults to `false`; when it is `true`, the tool's description is not sent to the model initially. Deferred loading is used with the tool search tool, which searches across large tool sets.

```json
{
  "type": "mcp_toolset",
  "mcp_server_name": "example-mcp",
  "default_config": {"enabled": true, "defer_loading": false}
}
```